"Will it get us under our rate limit?" asks the product manager of a songwriting app, where users trade lyric revisions with Claude for hours. An engineer has proposed letting the server remember each session so that the app stops resending it.

The proposal describes message threads, a beta Messages API feature switched on with the `thread` request field and the header `message-threads-2026-08-12`. The answer to the manager is no: threads change neither rate limits nor pricing.

What they change is request size and responsiveness. Because a follow-up request holds only the new messages, it stays small however long the session runs, and time to first token (the wait before Claude's reply begins) stays lower and steadier as the conversation grows. For a songwriter on the sixtieth revision of a chorus, that wait is the reason to adopt threads. Budget and throughput planning stay as they were.